`mkdir /workspace` fails on the iMac where a knitting-pattern generator is being tested, so the developer skips the step and launches the agent process from his Downloads folder. Generated patterns then land among his downloads.

Both results are expected with the `ant` CLI worker for a `self_hosted` environment in Claude Managed Agents (beta). The `--workdir` flag picks the directory where the worker downloads skills and where tools read and write files, and it defaults to `.`, the current directory. On macOS the root volume is read-only, so `mkdir` can't create `/workspace`.

A writable location such as a `workspace` directory in his home directory solves it. The directory must exist before the worker starts:

```bash
mkdir -p "$HOME/workspace"
ant beta:worker poll --workdir "$HOME/workspace"
```